**A cautious rollout of Claude in Slack: a worked example**

In the current Claude Tag beta (Team and Enterprise plans), anyone talking to Claude in a Slack channel gets that channel's access. One organization responded by retaining the default block on guest channels and withholding the product from its regulated group, Payments & Trust, with sign-off from its risk owner. Access went to units already working in Slack threads rather than to every channel, and the spend owner added the product's limits next to the caps already in place. That organization is Pluto, the Claude Enterprise customer in Claude Academy's worked example.